The `clearance` skill, invoked as `/ip-legal:clearance`, is a first-pass trademark clearance triage in the ip-legal plugin of Anthropic's claude-for-legal repository. It includes a non-lawyer gate: before issuing output, Claude is told to read `## Who's using this` and check the Role. When the Role is Non-lawyer, Claude is to warn that the output is a research triage, not legal advice. The warning adds that adopting, filing or investing in the mark on the triage alone has legal consequences, including an infringement suit over a mark that "passed" the check, and that a registered trademark attorney needs to evaluate before the user moves.